**One use case submission for a whole AWS organization**

A company that groups its accounts under AWS Organizations does not need to fill in the Amazon Bedrock use case form for Anthropic models in every account before adopting Claude Code. A single submission from the management account is enough, since child accounts receive the approval automatically. The identity making that submission must hold the IAM permission `bedrock:PutUseCaseForModelAccess`, and the API it calls is `PutUseCaseForModelAccess`.